A weekly review of the support inbox, an analysis of live chat trends or a support quality audit calls for looking across customer conversations. The WooCommerce Customer Support by Chatway plugin for Claude has a skill meant for such work, which examines Chatway conversations to find knowledge gaps, support trends and issues that keep recurring. It appears in the plugin as `chatway-support-insights`.